Henrik administers Claude for a publishing house on an Enterprise plan. An editor mentioned that Claude popped up a box asking for a login while browsing, and Henrik has been searching the admin pages for a toggle that controls it.

No such toggle exists. What the editor saw is Claude's secure sign-in form, where users enter credentials so that passwords stay out of the conversation, and it has no setting of its own on Team or Enterprise plans. It follows the browser instead: once the built-in browser in Claude Desktop or the Claude in Chrome extension is turned off, Claude can't request the form for that browser. Henrik should also know the platform requirement when staff ask why it doesn't appear. For a task started on claude.ai or in the Claude app, the form requires Claude Desktop on macOS or Windows.